**Q: Any Claude Cookbooks example of a LlamaIndex agent that uses tools?**

`ReAct_Agent.ipynb` covers that. The notebook sits in the `third_party/LlamaIndex` folder of Anthropic's Claude Cookbooks repository (anthropics/claude-cookbooks) and shows how to use LlamaIndex's `ReActAgent`. Two kinds of tool are named for it in the folder's README: Tools and QueryEngine Tools. The README's own wording is that the notebook helps you "use `ReActAgent` for using Tools and QueryEngine Tools." LlamaIndex, the framework the agent comes from, is a data framework for LLM-based applications that benefit from context augmentation.